`CLAUDE_CODE_RETRY_WATCHDOG` is the name associated with persistent retry mode in Claude Code. Version 2.1.239 changed how that mode handles two kinds of error: organization spend-limit errors and out-of-credits errors. On either one, persistent retry mode now fails immediately. Before the change, it waited indefinitely for a reset.